**Which content tools does the WordPress plugin for Claude expose? I'd like the exact names.**

The plugin's listing in the Claude marketplace shows twelve content tools in three groups. Five are for content items:

```
wpcom-content-items-create
wpcom-content-items-delete
wpcom-content-items-get
wpcom-content-items-list
wpcom-content-items-update
```

Another five are for terms:

```
wpcom-content-terms-create
wpcom-content-terms-delete
wpcom-content-terms-get
wpcom-content-terms-list
wpcom-content-terms-update
```

The remaining two are for content types:

```
wpcom-content-types-get
wpcom-content-types-list
```

Items and terms share the same five operations, namely create, delete, get, list and update. For content types, the listing shows get and list.